**`student_materials` and `source_packet` for grades 3–12**

`student_materials` is the document that Anthropic's `k12-lesson-plan-creation` skill tells Claude to emit for grades 3–12 reading and writing lessons. A second document, `source_packet`, is conditional: it is emitted as well if the anchor text is reproduced. Its only content is a reference to the passage registered in the `shared` part of `lesson.json`:

```
from_shared:passage
```